**Worked Example: Tidying a Project Folder with the Dropbox Plugin for Claude**

This illustration follows a project coordinator who wants to gather scattered launch materials into one Dropbox folder and share it, using the Dropbox plugin from the Claude plugin marketplace.

*Connecting.* She installs the plugin. When prompted, she completes Dropbox OAuth, the authorization step that links her account, and reviews the permissions being requested. From then on she makes her requests in plain language.

*Locating the material.* She does not remember every file name, which is workable because the plugin searches files and folders by name, keyword, type or location. She asks for files that match the keyword "launch" and then for those in a particular folder. The plugin can also browse folder and file metadata, the descriptive details about each item, so she looks through those details before deciding what to move.

*Reorganizing.* The plugin organizes folders by creating, copying and moving content. She asks Claude to create a folder called Launch, move the final documents into it and copy in a reference file that she also wants to keep in its original place. The plugin provides async job-status checks, where "async" is short for asynchronous, so the status of an organizing job can be checked.

*Sharing.* With the folder in order, she writes, "Create a shared link for the Launch folder." The plugin can inspect, create or reuse Dropbox shared links, and it does so after confirmation. Here she confirms, and the link for the Launch folder is created.